A dependency inventory that lists a Claude API SDK or the `ant` CLI as MIT is correct only for releases earlier than the first ones that use API version `2026-10-21`. Upgrading past that point calls for an edit to the record, if you keep one, and for nothing in your code on account of licensing. As an example, `@anthropic-ai/sdk` for TypeScript stays MIT below 1.0.0, while 1.0.0 and later fall under the Apache License, Version 2.0.